**Why does Claude Platform make me opt in with a beta header rather than just turning features on?**

A beta header is how you reach things that aren't yet part of the standard API. It gives you access to experimental features and new model capabilities ahead of that point. Background compaction is an example: it requests a conversation summary while the chat continues on its full history, it is in beta on select models, and it requires `compact-2026-09-04`. With the Python SDK, you name the beta on the call:

```python
response = client.beta.messages.create(
    model="claude-opus-5-6",
    max_tokens=8192,
    betas=["compact-2026-09-04"],
    messages=history,
)
```

On Amazon Bedrock (bedrock-runtime), where background compaction is available through the InvokeModel API, that beta value goes in the request body.